**Fields of a `github_repository` hash (Claude Managed Agents, Ruby SDK)**

`url`, `mount_path` and `authorization_token` accompany `type` in a `github_repository` resource, the hash that mounts a GitHub repository into a Claude Managed Agents session. `url` holds the repository's address. `mount_path` holds the location at which the repository is mounted. `authorization_token` holds a GitHub token. The finished hash is an element of the `resources:` array given to `client.beta.sessions.create` in Ruby.

```ruby
{
  type: "github_repository",
  url: "https://github.com/org/repo",
  mount_path: "/workspace/repo",
  authorization_token: "ghp_your_github_token"
}
```